**Seeing thinking mismatches on requests that returned no error**

On models such as Claude Opus 5.5 and Claude Fable 5.1, a request can replay `thinking` blocks that no longer match their conversation and still succeed. To make those preserved-thinking check failures visible, send the `thinking-binding-controls-2026-08-01` beta header and leave `prefix_mismatch_behavior` unset. For a request that fails the check yet receives no error, the response's `input_transformations` then lists each failed block as a `thinking_mismatch_allowed` entry.